Claude Platform on AWS accepts two authentication methods. AWS IAM with Signature Version 4 (SigV4) request signing is the primary method, and API key authentication is the other. The choice affects how a request proves who sent it, while the base URL and the request format are identical for both. A request written for a SigV4 caller therefore goes to the same base URL, in the same format, as one sent with an API key.